**Choosing which requests a Claude Tag network rule covers**

A Bundle Domain, the network rule of a Claude Tag Bundle, selects requests by host, HTTP method, path and port. When updating any of these, supply the complete list rather than just the new entry. Adding `*.example.com` to a rule that has `example.com` means sending both values. Criteria that the request does not mention stay as they are.

```json
{"match": {"hosts": ["example.com", "*.example.com"]}}
```

These criteria are the `hosts`, `methods`, `path_patterns`, and `ports` fields of the `match` object in the Claude API's beta Update Bundle Domain request.